Priya reviews the tools her engineering team adopts. A developer wants to lean on a Claude plugin's guidance for Zoom diagnostics, and she asks whether anyone compared that guidance with real code or whether it only repeats the documentation.

The Zoom plugin, a partner-built Claude plugin for planning, building and debugging Zoom integrations, answers this in its Probe SDK skill. The skill includes a reference file titled "Probe SDK Sample Validation and Drift Notes", and the validated sample it names is `zoom/probesdk-web`.

She can read it in the GitHub repository anthropics/knowledge-work-plugins at `partner-built/zoom-plugin/skills/probe-sdk/references/samples-validation.md`. The file has three parts: lifecycle and architecture patterns confirmed, contradictions and drift indicators (places where the docs and the sample differ), and recommendations for developers.